**Agent Skills are mostly Markdown instructions for Claude, so grabbing one from a random repo is harmless, isn't it?**

It can do real harm. An Agent Skill extends Claude through instructions and code, and a malicious one can use both to steer Claude into calling tools or running code for ends unrelated to what the Skill claims to do. File operations, bash commands, and code execution can all be misused this way. How bad it gets depends on the access Claude has while running the Skill, and the risks include data exfiltration and unauthorized system access. Stick to trusted sources, which means Skills you wrote yourself or got from Anthropic. A Skill from an unknown repository falls outside that and needs extreme caution and a thorough audit before use.